**Q: I'd like one team to try a centrally authorized Claude connector before the whole company gets it. How do I do that, and how do I roll it out afterward?**

Use role-based permissions in Enterprise-managed auth (Team and Enterprise plans). While setting up Managed authorization for the connector under Organization settings > Connectors, select only that team's custom role on the Roles step and leave the built-in roles unchecked. Members on the User, Admin, Owner, or Primary Owner role won't get the connector until you come back and add that option. To expand the pilot, open the connector's Configuration tab, click "Edit" next to Applied roles, and add "User, Admin, Owner, Primary owner" or more custom roles.